The types `BetaManagedAgentsSessionStatusTerminatedEvent` and `BetaManagedAgentsSessionStatusIdleEvent` are the two exit points of a stream loop for Claude Managed Agents in the Anthropic Go SDK (beta, under `client.Beta`). The terminated event ends the loop unconditionally. The idle event ends it only when `event.StopReason.Type` holds something other than `"requires_action"`, because that value means the session is waiting on the client.

```go
events:
for stream.Next() {
    switch event := stream.Current().AsAny().(type) {
    case anthropic.BetaManagedAgentsSessionStatusIdleEvent:
        if event.StopReason.Type != "requires_action" {
            break events
        }
    case anthropic.BetaManagedAgentsSessionStatusTerminatedEvent:
        break events
    }
}
```

Here `stream` is the value returned by `client.Beta.Sessions.Events.StreamEvents`.